`stream.detachShareView(userId)` ends VideoPlayer-based viewing of a screen share in the Zoom Video SDK for Web, undoing `attachShareView`. What it resolves to may be an array of elements or one element. For that reason the example in the partner-built Zoom plugin tests the result with `Array.isArray`, then calls `.remove()` on every array item, or on the single element if one came back.

```javascript
const elements = await stream.detachShareView(userId);
if (Array.isArray(elements)) {
  elements.forEach(e => e.remove());
} else if (elements) {
  elements.remove();
}
```